# How to start a self-hosted worker with a custom tool

These steps use the Anthropic Python SDK's beta, async-only environment worker to run a managed agent's tools on infrastructure you operate.

**1. Prepare isolation.** The standard `bash` tool runs unrestricted commands on the host, so place the worker inside a container or another isolation boundary you control. The file tools are confined to the workdir, which is the directory the session works in.

**2. Import the standard tools.** The module `anthropic.lib.tools.agent_toolset` holds the `agent_toolset_20260401` implementations (`bash`, `read`, `write`, `edit`, `glob`, `grep`) and `AgentToolContext`, the object that manages the workdir and skills. `beta_agent_toolset_20260401(env)` returns an ordinary `list[BetaAsyncFunctionTool]`, so adding a tool is list unpacking.

**3. Define your tool and run the worker.**

```python
import os
from anthropic import AsyncAnthropic
from anthropic.lib.tools import beta_async_tool
from anthropic.lib.tools.agent_toolset import beta_agent_toolset_20260401

client = AsyncAnthropic()


@beta_async_tool
async def deploy(target: str) -> str:
    ...


await client.beta.environments.work.worker(
    environment_id=os.environ["ANTHROPIC_ENVIRONMENT_ID"],
    environment_key=os.environ["ANTHROPIC_ENVIRONMENT_KEY"],
    workdir="/workspace",
    tools=lambda env: [*beta_agent_toolset_20260401(env), deploy],
).run()
```

`tools` accepts either a list or a function that receives each session's `AgentToolContext`. Leaving it out gives `beta_agent_toolset_20260401(env)`. To remove a tool, filter the list, as in `[t for t in beta_agent_toolset_20260401(env) if t.name != "bash"]`.

**4. Let it loop.** `worker(...)` returns an `EnvironmentWorker`, and `run()` continues until the task is cancelled. While running, the worker polls for work, sets up the workdir and skills for each session, executes the tools, and keeps the work item alive until that session is done.

Shell commands will not see the worker's `ANTHROPIC_*` variables, because `bash` does not inherit them. Its environment is set through `AgentToolContext(env=...)`.